**Q: Checking prompts is fine, but I also want to vet the tool calls Claude makes before they execute. Possible with inference hooks?**

It is. Turn on the inference hooks setting named "Validate tool calls." With it on, Claude sends tool calls to your organization's hook server before they run, in addition to the prompts it already sends there.

The hook server is the one your organization hosts for inference hooks, the Claude Enterprise feature in which your own policy produces an allow or deny answer. Sending tool calls ahead of execution depends on that setting being on, so confirm it with an Owner or Primary Owner, the roles that manage inference hooks.